`deploymentLogo` is a Claude Desktop setting for third-party (3P) deployments that shows the organization's logo beside the organization announcement. Its value is a PNG image, pasted as a base64 `data:` URI. The setting was added in v5.11492.0 (2026-11-12). Update all devices before putting `deploymentLogo` in a device profile.